OAuth tokens and other credentials that vanish each time an MCP Inspector v2 container stops are expected behavior. Docker containers have no OS keychain, so the Inspector (a developer tool for testing Model Context Protocol servers) holds its secrets in memory until the container exits. This applies whenever nothing is mounted at `/home/node/.mcp-inspector`. Mounting a volume there moves secrets to a file on disk, which is plaintext unless a key is supplied.